The `dependencies` array in a Claude Code plugin's manifest, `.claude-plugin/plugin.json`, lists the other plugins that it relies on. Unversioned entries and entries with a version constraint can sit side by side in the same array. In this manifest, `deploy-kit` accepts any version of `audit-logger` and restricts `secrets-vault` to the range `~2.1.0`:

```json
{
  "name": "deploy-kit",
  "version": "3.1.0",
  "dependencies": [
    "audit-logger",
    { "name": "secrets-vault", "version": "~2.1.0" }
  ]
}
```